The Zoom Marketplace portal is the route that the partner-built Zoom plugin's meeting-details-with-events guide (anthropics/knowledge-work-plugins) recommends for most apps when configuring event subscriptions. The developer opens the app at marketplace.zoom.us, goes to **Feature** → **Event Subscriptions**, and clicks **Add Event Subscription**. The form takes a subscription name, "Meeting Events" in the guide's example, and an event notification endpoint URL such as `https://yourapp.com/webhooks/zoom`. After selecting the events, the developer saves and activates the subscription.